Existing sessions keep going when their Managed Agents environment is put into a read-only state. That combination suits a developer who wants to freeze an environment such as `my-dev-env` without interrupting the sessions created against it. The operation with this effect is called archiving, and in the beta namespace of the Claude PHP SDK it is `$client->beta->environments->archive()`.

```php
// Read-only from here on; existing sessions continue
$client->beta->environments->archive($environment->id);
```